**How does my customer know the link worked?**

*Writing support macros. What should someone see once they've linked their user profile in Anthropic's Verification Portal, and what's their next move?*

Tell them to look for the **Profile linked** confirmation, which comes with two buttons: **View programs** and **View linked accounts**.

The customer stays in the Verification Portal after that screen. From there they can view the Anthropic programs available to their organization and apply for them. Linking doesn't approve anything by itself. It connects the Claude Platform user profile to their organization. The portal doesn't send them back to your product either, so your macro should ask them to return once they have finished.